**Replacing calls that passed only an enum in Java**

Older Java code could create an always-allow policy for Claude Managed Agents (beta) by passing a single-member enum to `of(type)` on the class or to `ofAlwaysAllow(type)` on a union. Neither form exists in Java SDK v3. Once `type` became a value that the builder sets, the class had no required field left, and both enum-taking methods were removed. Construct the policy with an empty builder instead: `BetaManagedAgentsAlwaysAllowPolicy.builder().build()`.